A teachers' union representative worries that every district will have to work out AI from scratch while exhausted staff absorb the extra load. Panorama, the K-12 company using Claude in Amazon Bedrock, describes a plan for this in Anthropic's case study. John Kennedy, formerly founder and CEO of Mesa (acquired by Panorama in 2023), says, "We're creating implementation models based on real educational data that districts can share, establishing clear pathways for responsible AI adoption." The company's stated aim is to "increase capacity in K-12 education when it's most needed—reducing teacher burnout while enabling personalized learning experiences." It intends to get there by developing education-specific AI implementations. These are stated as ongoing work and goals, not finished results.